**I only want to see how a session ended. Must I read it from the top?**

*Hi! Long Claude Code sessions, and I mostly care about the last few turns.*

No, you can begin at the end. The Claude Compliance API's local session messages endpoint, `GET /v1/compliance/apps/sessions/local/{session_id}/messages`, sorts oldest first unless you pass `order=desc`, which puts the most recent messages first. Local sessions are those on a user's machine, and the endpoint requires Claude Enterprise.

Choose the direction before you start paging. Each `next_page` cursor is bound to the sort order that produced it, so a cursor from an oldest-first walk is rejected with a 400 if you send it alongside `order=desc`. To change direction, make a fresh request with no `page` parameter.